While a nonprofit's Google Workspace was sending Claude mismatched emails for seat provisioning (SCIM) and single sign-on, several caseworkers ended up on free personal accounts without noticing. The director of operations, Ruth, has been emailing reminders that tell people to stop and call her if Claude looks unfamiliar.

A setting replaces the reminders. Ruth enables "Restrict organization creation" in her organization's Identity and access settings. It prevents people who aren't yet provisioned from accidentally creating free personal accounts, and blocked people see a clear error instead of landing on a personal account. For the rogue free accounts that were created before the restriction was on, she contacts Claude's Support team to have them removed. The mismatch behind all this affects Enterprise plans, like Ruth's, and Console organizations that use SCIM provisioning.